A QA engineer named Tomás wants to check the working tree and then run the test suite once Claude Code finishes its edits. He types both lines while Claude is still working and wonders why neither has started:

```bash
! git status
! npm test
```

The `!` prefix runs a shell command directly without going through Claude, and entries submitted during a turn go into Claude Code's queue. Queued shell commands and queued commands are held until the turn ends. Claude Code then runs them one at a time in the order they were queued, so `git status` runs before `npm test`.

Ordinary messages differ, because they can reach Claude mid-turn once running tool calls finish. Some commands, such as `/status`, skip the queue and run as soon as they are sent.